Enforceability, prosecution history, IPR (inter partes review) outcomes, license availability and the assignee's enforcement history are questions that a first look at blocking patents leaves open and that a real freedom-to-operate study would settle. Listing them is a required step for Claude under fto-triage, the freedom-to-operate triage skill in the ip-legal plugin of the claude-for-legal GitHub repository published by Anthropic.